An operations lead at an accounting firm wants a report of which add-on abilities each agent has, split into those from Anthropic and those her team built. Her developer's first attempt fails because it expects every version value to be an integer.

The report reads the `skills` array returned by Get Agent (`GET /v1/agents/{agent_id}`), a beta Managed Agents endpoint of the Claude API. In the example response, each entry has `skill_id`, `type` and `version`:

```json
"skills": [
  {"skill_id": "xlsx", "type": "anthropic", "version": "1"},
  {"skill_id": "skill_011CZkZFNu9hAbo3jZPRgTmx", "type": "custom", "version": "2"}
]
```

The `type` field gives the split: `"anthropic"` for an Anthropic skill and `"custom"` for a custom one. The failure comes from the data types. Skill versions are strings such as `"1"`, while the agent's own top-level `version` is a number, such as `1`.